Structured outputs that work on `claude-opus-5-5` may not be available after a switch to `claude-fable-5-2`, depending on how the organization handles encryption keys. In the affected case, each migrated request should lose its `output_config.format` and `strict: true` settings, and the application should check the output itself. The condition is the use of customer-managed encryption keys (CMEK), under which Claude Fable 5.2 lacks the structured outputs support that Claude Opus 5.5 has.